**`CLAUDE_CODE_ENABLE_TODO_TOOLS`**

`CLAUDE_CODE_ENABLE_TODO_TOOLS` is the Claude Code variable that brings back the todo and task-tracking tools on models where they were withdrawn. Claude Code 2.1.233 made those tools (TaskCreate/Get/Update/List and TodoWrite) no longer available on Opus 4.8, Sonnet 5, Fable 5, Mythos 5 and newer models. Setting the variable to 1 restores them:

```
CLAUDE_CODE_ENABLE_TODO_TOOLS=1
```